A staff engineer wants more ownership in the Model Context Protocol (MCP) project and has been counting merged pull requests as her measure of readiness. The Maintainer nomination checklist in SEP-2148, the MCP Contributor Ladder (created 2026-01-15, status Final), asks for more than volume:

```
**Requirements:**
- [ ] Member for 6+ months with sustained, high-quality contributions
- [ ] Links to demonstrated leadership in WG, IG, or significant initiatives
- [ ] Evidence of representing MCP's interests above employer/organization interests
- [ ] Deep understanding of MCP vision, roadmap, and design principles
- [ ] Security and governance onboarding completed (or scheduled)
```

WG stands for Working Group and IG for Interest Group. She needs links showing leadership in one of those or in a significant initiative, plus evidence of putting MCP's interests ahead of her employer's. The onboarding may be merely scheduled at nomination time. Six months of membership brings eligibility for consideration, not an entitlement.